**What goes on the machine, and what stays with people**

A systems administrator is provisioning a server for self-hosted agent sandboxes and must know which secrets and processes belong on it.

In the openshell-policy architecture in anthropics/claude-quickstarts (Claude Managed Agents with NVIDIA OpenShell), the sandbox host holds the environment key and the gateway client certificate. It runs:

- `start.sh`, with `ant beta:worker poll`, which claims work using the environment key
- `../openshell/on-work.sh` with `dispatcher/hook.sh`
- the OpenShell gateway
- `agentpolicy grow`, the reviewer service
- `agentpolicy collect-audit`, the audit collector
- `openshell-prover`, which makes every containment decision

The operator side is separate and calls the API with its own credential. The policy owner sits on that side and signs `ceiling.yaml`, the file stating the most network access a kind of agent may ever hold.